HIPAA status for OpenTelemetry API tracing on Claude Platform is "Not eligible". That status comes with one allowance: a HIPAA organization can export metadata to its destination, the OTLP endpoint that receives spans. Such an organization might find that its spans lack prompts and responses even when the destination is set to **Full content**.